**Q: I was about to wrap every Anthropic SDK call in my own retry loop, since I assumed the SDK throws on the first 429 or 500. Do I need to?**

That assumption is wrong: the Anthropic SDKs already retry for you. They automatically retry 429 and 5xx errors from the Claude API using exponential backoff, meaning the wait grows between attempts. The default is `max_retries=2`. The 5xx range includes both 500 `api_error` and 529 `overloaded_error`.

Keep those built-in attempts in mind before adding a loop of your own on top. Also handle one case separately: a 429 caused by your usage tier's monthly spend cap is not cured by retrying, and attempts fail until access resumes. On the Messages API its `error.details.error_code` is `enforced_spend_limit_reached`.